**Q: We ran the GCP example of Claude apps gateway, which begins with a placeholder first pass on the config. Why doesn't the AWS Terraform deployment work that way?**

A: The AWS deployment in `examples/gateway/aws/terraform` of anthropics/claude-code has no placeholder first pass for two reasons. First, the gateway config, `gateway.yaml`, is baked into the container image, so its contents are fixed when the image is built. Second, the `public_url` setting in that config is your own internal hostname. You choose it up front, and you already hold its ACM (AWS Certificate Manager) certificate, so the value is known before anything is deployed. Fill in `gateway.yaml` completely from the start.